The iterative prompt engineering cycle in Claude Academy's course Claude with Google Cloud's Vertex AI has five steps:

1. Set a goal, which means defining what the prompt should accomplish.
2. Write an initial prompt as a basic first attempt.
3. Evaluate the prompt by testing it against your criteria.
4. Apply prompt engineering techniques, which are specific methods for improving performance.
5. Re-evaluate to verify that the changes actually improved the results.